`DROP DATABASE <database>_restored;` has two uses when you test a self-hosted Claude Managed Agents backup on Kubernetes. After a failed load, fix the cause, run the statement, and then create the second database and load the backup again. At the end of the test, run it as the database administrator to delete that second database.

```sql
DROP DATABASE <database>_restored;
```